# Four activities for a user's synced Claude Code data

The Compliance API activity feed, read with `GET /v1/compliance/activities`, uses four activity types to record changes to an individual user's Claude Code data on Anthropic servers. All four share a pattern: a boolean `deleted_all`, plus two optional counters, `keys_written_count` and `keys_deleted_count`, each a number or null. What the counters count depends on the type.

**Marketplaces.** `claude_code_user_marketplaces_updated` (object `ClaudeCodeUserMarketplacesUpdated`) covers the user's plugin marketplace selections. A selection is counted as written when it was added or its source changed, and as deleted when it was removed. `deleted_all` is true when a single request removed every marketplace selection.

**Plugins.** `claude_code_user_plugins_updated` (object `ClaudeCodeUserPluginsUpdated`) covers plugin selections, meaning which plugins are installed and enabled. Here the written count takes in selections that were added or whose enabled state changed, and the deleted count takes in removed ones. `deleted_all` marks one request that removed all plugin selections.

**Memory.** `claude_code_user_memory_updated` (object `ClaudeCodeUserMemoryUpdated`) reports that the user's synced private memory was updated or deleted. Its unit is the memory file path: paths created or updated go into `keys_written_count`, and removed paths into `keys_deleted_count`. A true `deleted_all` means that the entire synced memory for this scope was deleted in one request.

**Settings.** `claude_code_user_settings_updated` (object `ClaudeCodeUserSettingsUpdated`) reports that synced settings were updated or deleted. It counts settings entries created or updated, and entries removed. Its `deleted_all` is true when the whole synced settings store was deleted in one request.

A `keys_written_count` of 2 therefore means two file paths on a memory activity and two settings entries on a settings activity, so the number has to be read together with `type`.